Translating Italian messages into Swahili, or answering French users in French, is the kind of work that Claude's multilingual support covers. Some platforms list two APIs for this capability and others list one. A developer on Microsoft's platform is in the second group: the Messages API is listed, for all Claude models, and Managed Agents is not. Multilingual Claude applications on Microsoft Foundry therefore have the Messages API as their listed route, whichever Claude model they use.